After rebuilding both containers to suit the company's outbound proxy, a developer at a toy maker has to make the cluster run those builds. In a Claude Enterprise MCP tunnel Helm install, each image that you built for a forward proxy is selected in `values.yaml` with `repository` and `digest`:

```yaml
gateway:
  image:
    repository: <your-tunnel-gateway-repository>
    digest: <your-tunnel-gateway-digest>
tunnel:
  client:
    image:
      repository: <your-tunnel-client-repository>
      digest: <your-tunnel-client-digest>
```

`gateway.image` is for `tunnel-gateway`, the stack's proxy, and `tunnel.client.image` is for `tunnel-client`. The file already contains `gateway` and `tunnel`, so nest the new values under those keys. Name a pull Secret under `imagePullSecrets` and make sure that it exists before deploying. Then render the chart and confirm that the images carry your digests. If you built no images, this step doesn't apply.